Overclaiming, such as reading causation into a confound where another factor explains the link, is better caught before a committee hears it. A user who has charted a CSV in the Claude app at claude.ai (web or desktop) can rehearse: Claude selects a few cells from the correlation grid, asks what conclusion the user draws from each, and points out where that conclusion goes too far. The user sets this up by asking Claude to turn the matrix into a quiz.